A site reliability engineer needs a large set of logs analyzed, but he is midway through a fix in Claude Code and wants only the conclusion, not pages of log lines in his conversation.

A subagent handles this. In Claude Code, a subagent's name, description and tool list load at session start, while its body loads only when it is called via the Agent tool. It runs in its own isolated context window, and only its final message, a summary plus metadata, returns to the main session.

Anthropic's June 18, 2026 article on steering Claude Code rates the context cost as low and recommends subagents for running work in parallel or for side tasks that should run in isolation, such as deep search, log analysis or a dependency audit. Subagents are defined as markdown files in `.claude/agents/`.